**Azure-hosted Foundry: any Fable or Mythos model for compaction plus preserved thinking?**

None. Microsoft Foundry (hosted on Azure) has no Claude Fable or Claude Mythos entry for this beta, which lets thinking blocks remain valid in turns kept after the API summarizes earlier messages. Four models are supported there through the Messages API:

1. Claude Opus 5.5
2. Claude Sonnet 5.6
3. Claude Sonnet 5.5
4. Claude Haiku 5.5

Claude Fable 5.2, Claude Fable 5.1, Claude Mythos 5.2 and Claude Mythos 5.1 are listed for the other hosting option, Microsoft Foundry (hosted on Anthropic), as well as for the Claude API and Claude Models on Google Cloud (Google managed). The required beta header is `compact-2026-09-04`.